To tell whose files are whose, a print shop's developer makes the agent put an order number in every imposition spreadsheet's filename. She would rather ask directly for what one run produced.

Claude Managed Agents (beta) ties deliverables to the session. The agent writes output files to `/mnt/session/outputs/` inside its sandbox, and the Files API retrieves them in two steps. First, list files with the session ID as `scope_id`. Second, download by file ID. Filtering by `scope_id` requires the `managed-agents-2026-04-01` beta header on the list request, so this Python call goes through the `beta` namespace and passes the header explicitly:

```python
files = client.beta.files.list(scope_id=session.id, betas=["managed-agents-2026-04-01"])
for file in files:
    print(file.id, file.filename)
```

Each printed ID can then be passed to `client.files.download`.